**`agent_toolset_20260401`**

`agent_toolset_20260401` is the toolset type found in an agent's `tools` array in the example response of List Agents (`GET /v1/agents`), part of the Claude API's Managed Agents beta. The entry includes a `configs` array, empty in the sample, and a `default_config` object that holds an `enabled` flag and a `permission_policy` such as `{"type": "always_ask"}`.

```json
"tools": [
  {
    "configs": [],
    "default_config": {
      "enabled": true,
      "permission_policy": {"type": "always_ask"}
    },
    "type": "agent_toolset_20260401"
  }
]
```